**When members still can't add Claude Science app work after setup**

Finishing Claude Science setup doesn't always let members bring over their standalone app projects. If the organization uses customer-managed encryption keys (CMEK), has zero data retention for Claude Code, or has HIPAA or FERPA compliance enabled, **Set up** doesn't enable that permission. Organizations whose data and compliance configuration isn't yet supported also start with it off, when it's offered at all. The fix is for an admin to open **Organization settings > Claude Science** and switch on **Allow members to add previous Claude Science app work**.